Beyond its required `source` or `content`, a command in the `commands` object map of a Claude Code plugin manifest (`plugin.json`) can be refined in four optional ways. To let it use certain tools with no prompt, list them as strings in the `allowedTools` array. To give it a default model, set the string `model`. A hint like `[file]` after the command name comes from `argumentHint`, and the text shown for the command comes from `description`.

```json
{
  "commands": {
    "about": {
      "content": "Explain what the deploy-tools plugin provides.",
      "description": "Describe this plugin"
    }
  }
}
```